**Q: My understanding is that the ecosystem test projects in the Anthropic TypeScript SDK repo can't accidentally resolve packages from the repo's own `node_modules`. Is that right? And can I inspect a project after it runs?**

That is right. The runner behind `pnpm test:ecosystem` executes each project from a temp copy, placed next to a copy of `.pack/`, the directory that holds the packed SDK tarball. Because of this layout, nothing resolves from the repo's `node_modules`.

You can inspect a temp copy afterwards. Failed projects are always kept, and passing `--keep` keeps the temp copies of the other projects as well. A separate flag, `--jobs N`, runs projects in parallel.